Seeing a structured-output argument still listed on a method does not prove that 0.x usage works on the `anthropic` Python SDK 1.x. Three helpers, `messages.count_tokens()`, `messages.stream()` and `beta.messages.stream()`, once accepted a schema dict there and now raise `TypeError` for one. Three other places lost the argument outright: batch params, `beta.messages.count_tokens()` and `beta.messages.create()`. The argument in both cases is `output_format`, and a dict schema belongs elsewhere.

```python
client.messages.stream(..., output_config={"format": {"type": "json_schema", "schema": Order.model_json_schema()}})
```